A product manager spends Monday mornings hopping between three apps: one for the numbers, one for the slides and one where the team tracks its work. He wonders whether Claude handles only one linked app at a time or whether he can chain them.

Anthropic reported on April 23, 2026 that people often connect multiple apps and use them together in a single conversation with Claude. The links are called connectors, and each gives Claude access to a service on the user's behalf. Anthropic's illustrative example matches his routine closely: a product manager pulls a query from Amplitude, turns it into a Canva deck and drops the link into Asana for the team, all without leaving the conversation. To work the same way, he would connect all three services and carry the steps out in one thread.